# Runbook: the refusal fallback middleware didn't run as expected

Follow these steps when an application uses a Claude SDK's beta refusal fallback middleware and a request wasn't retried on a fallback model, or the retry behaved oddly.

**Step 1. Confirm that the tool has the middleware.** Python, TypeScript, C#, Go, Java, PHP and Ruby do. Traffic from the Rust SDK or the `ant` CLI has no such middleware.

**Step 2. Look at how the first request ended.** A retry follows only `stop_reason: "refusal"`, and any refusal category qualifies. When the first request returned an error instead, the middleware did its job by staying out of the way: the error is delivered to the caller as usual.

**Step 3. Check the namespace.** The call has to be Create a Message through the beta namespace. Other calls are left alone.

**Step 4. Check where it's registered.** The middleware belongs on the client. There it receives the request before a cloud platform's client rewrites it.

**Step 5. Check the order.** Suppose a client registers three pieces of middleware in this sequence:

1. Request logging
2. Refusal fallback
3. Timing

A retry starts at the fallback middleware and passes only through what was registered later. Timing sees every retry, while request logging sees none of them. If retries seem to be missing from the logs, they may have happened without being recorded, so move the logger after the fallback middleware.

**Step 6. Inspect the list.** An empty fallback list turns the middleware off entirely.